A research assistant at a museum, Elena, is prototyping a catalog helper with Claude on Amazon Bedrock. Her material includes photographs of objects and PDF exhibition catalogs. She wants answers that point back to their origin, and she sends the same long background text with each request.

One module of the Claude Academy course "Claude with Amazon Bedrock" gathers the topics behind these needs. "Features of Claude" covers extended thinking, image support, PDF support, citations, prompt caching and the rules of prompt caching.

Elena can match lessons to her project: Image support for the photographs, PDF support for the catalogs, and Citations for answers with references. For the repeated background text there are two separate lessons, Prompt caching and Rules of prompt caching. The module follows Retrieval Augmented Generation and finishes with a quiz on features of Claude.